Password-free sign-up for existing Claude users and usage paid by a user's own organization both rest on one step: a person approving a product's request from their Claude account. Anthropic provides that step through Claude Platform OAuth. Developers should plan around its prerelease status. As a Beta Service, it falls under their agreement with Anthropic (the Commercial Terms of Service, for example) and the Service Specific Terms. Production use might not be appropriate, and endpoints, parameters, and behavior are all open to change during the beta.